**The first request of a Resumable Messages turn**

Resumable Messages (beta, Claude API) starts with a request that holds three things: the `resumption-2026-10-08` beta header, the user message, and a `resumption` parameter of type `enabled`. In the Python SDK, the header value goes in `betas`:

```python
import anthropic

client = anthropic.Anthropic()

with client.beta.messages.stream(
    model="claude-opus-5-6",
    max_tokens=32768,
    messages=[{"role": "user", "content": "Write a 20,000-word guide to SQL indexes."}],
    resumption={"type": "enabled"},
    betas=["resumption-2026-10-08"],
) as stream:
    response = stream.get_final_message()
```